**Isn't `javascript_exec` sandboxed away from the page?**

*I assumed scripts from Claude's browser tool ran with reduced rights, so I planned to enable it everywhere.*

That assumption is wrong. The `javascript_exec` member of the Claude API's browser toolset runs with the page's full privileges. For that reason, use it only in browser sessions that hold no credentials.

It is off by default. Enable it only when your executor, the code carrying out Claude's browser actions, implements it and the task actually needs it:

```json
{"type": "browser_toolset_20260801", "configs": {"javascript_exec": {"enabled": true}}}
```

For sessions that are signed in to an account, send the plain `{"type": "browser_toolset_20260801"}` entry, which leaves scripting disabled and still offers members like `read_page` and `left_click`.